Meeting summaries from a note-taking tool on the Claude API keep omitting who owns each action item. The developer has changed "include owners" to "always include owners" and rerun his eval, and the difference was too small to distinguish from ordinary run-to-run variation.

That variation is the eval's noise floor, and a hill-climbing change (one edit, tested by rerunning a fixed eval) has to exceed it to be measurable. The way to get there is to fix the targeted behavior at its root: rewrite the section that causes it, or add the missing rule or capability. Rewording a line tends to produce an effect the eval cannot see.

Suppose the transcripts reveal that his output-format section describes action items as plain bullets with no place for a name. Rewriting that section so each item carries an owner addresses the cause directly.